Two million input tokens and half a million output tokens add up to $18 at base rates of $4 and $20 per million: $8 for input plus $10 for output. The Batch API, at 50% off input and output, brings the same volume to $9. With prompt caching, a million tokens cost $5 to write for 5 minutes, $8 to write for 1 hour and $0.20 to read. All of these rates belong to Claude Opus 5.5.